A hotel group's learning portal lists employees' Claude courses but stops after the first batch. The developer tried sending page numbers 2, 3 and 4 to get the rest.

The Admin API endpoint `GET /v1/organizations/academy/enrollments`, which lists Claude Academy enrollments, paginates with a value taken from each response. A response includes `next_page`, and the following request sends that value as the `page` parameter, with the same filters and order as before:

```
GET /v1/organizations/academy/enrollments?order_by=updated_at&order=asc
GET /v1/organizations/academy/enrollments?order_by=updated_at&order=asc&page=<next_page>
```

Here `<next_page>` stands for the value from the previous response. The portal repeats the second request, replacing the value each time, and keeps `order_by`, `order` and any `updated_at` filters unchanged. On the last page `next_page` is `null`, which is the signal to end the loop.